**Q: I've got a pile of items that each need a couple of processing steps in a Claude Code dynamic workflow. It seems wasteful for the quick ones to sit around until the slowest item clears step one. Is there a way to let them run ahead?**

Yes, that is what `pipeline` does. In the JavaScript orchestration script behind a dynamic workflow, it has this form:

```javascript
pipeline(items, stage1, stage2, ...)
```

Every item passes through the stages in sequence, but independently of the other items. Item A can already be in stage 2 while item B is still in stage 1. Compare `parallel([...])`, which runs a batch of agents concurrently and is a barrier: it holds the script until the whole batch has finished.